**I'm tracing data through the claude-for-manufacturing skills. Who writes supplier bid records, and who reads them?**

Under the plugin's supplier-bid contract, the `supplier-quote-request` skill is the only emitter. It writes at two points: step 11, when a returned bid is ingested, and step 13, when the buyer states a decision. There are two consumers. `supplier-quote-request` reads the records itself at step 12, the comparison of bids. The `quote-build` skill reads them at the cost buildup, where the awarded bid becomes a sourced outside-processing line. The contract serves chain 5 of the plugin's skill chains, and it also serves any sourcing event that a quote started.